An auction house's developer publishes the lot-description plugin with a single call and has two unanswered questions. If the call fails, was anything saved? If it succeeds, do the cataloguers have the build?

The Plugins API for Claude Enterprise organizations supports one step before the upload and one after. Beforehand, record the plugin's `latest_version_id`, which is needed to find out whether a failed upload was stored. Afterward, read the plugin again and compare `served_version_id`, the version members get, with the `id` in the upload response. In the Python SDK:

```python
client = anthropic.Anthropic()
plugin_id = "plugin_01Hq3vX8kZcN2mB7pR4tY9wL"

latest_before = client.organization.plugins.retrieve(plugin_id).latest_version_id

with open("dist/lot-descriptions.zip", "rb") as archive:
    version = client.organization.plugins.versions.create(
        plugin_id,
        files=[archive],
        release_notes="Adds condition notes.",
    )

plugin = client.organization.plugins.retrieve(plugin_id)
print(plugin.served_version_id == version.id)
```

The reads require the `read:plugins` scope on an Enterprise Admin API key, and the upload requires `write:plugins`.